A standup update drafted from Slack activity is laid out as one heading and three bulleted lists. Its top line follows the pattern `*Standup for <display name> — <today's date>*`, and below it come `*Done:*`, `*Doing:*` and `*Blockers:*` in that order. The template's line for the last list is `- None / Item 1`, so "None" is an allowed entry there. Step 5 of `standup`, a command in the partner-built Slack plugin of the anthropics/knowledge-work-plugins repository, sets out this format.